A team running self-hosted Claude Managed Agents sessions (beta) through the `ant` CLI might want a 30-second gap between memory syncs, or no store deletions at all. The CLI worker can't provide either, because it is fixed at 15 seconds with deletions on. Those settings belong to an SDK worker. In Python they are `memory_sync_interval` and `memory_sync_deletions`; TypeScript names them `memorySyncIntervalMs` and `memorySyncDeletions`, and Go uses `MemorySyncInterval` and `MemorySyncDeletions`. They are supplied at construction, including inside a webhook handler, to `EnvironmentWorker`.